**Tracing four figures in a hillclimb report back to their data**

A reviewer auditing a hillclimb `report.html` (Claude API skill, state schema v2) can follow each figure to one of two places in the state: the per-case results or a per-variant fallback. Take this example row, graded on a binary metric `valid_sql` and a float metric `clarity`:

```json
{
  "id": "case-12",
  "prompt": "List last month's top sellers.",
  "split": "val",
  "tags": ["joins"],
  "results": {
    "v1": [
      {"rep": 0, "scores": {"valid_sql": 1, "clarity": 0.8}},
      {"rep": 1, "scores": {"valid_sql": 0, "clarity": 0.6}},
      {"rep": 2, "scores": {"valid_sql": 1, "clarity": 0.7}}
    ]
  }
}
```

**The `valid_sql` cell.** The metric is binary and there is more than one rep, so the cell reports how many reps passed: `67% (2/3)`.

**The `clarity` cell.** Being a float, it is displayed in the form `mean ± sd`.

**The `% (n/N)` aggregate.** The renderer computes it from `examples[].results` when it renders, as it does for every aggregate in the UI. Filtering by the `val` split or the `joins` tag changes the listed rows, and the figure still agrees with them.

**A `train_score` for `v1`.** No row above scores it. A value taken from `summary.json` can reach the report through `variants[].metrics`, the fallback reserved for metrics that no example's `scores` contains. The condition is strict: if `train_score` turns up in the per-row `scores`, the renderer ignores the per-variant value. For the same reason, a `valid_sql` number placed in `variants[].metrics` has no effect here.